Two safety labels can appear on a machine in the daily floor map. "see safety block", together with an outline in the critical colour, marks a machine that has a safety-flagged diagnosis record, and it points to the block that comes first under the title, ahead of the map. "blocked, safety status unknown" marks a machine whose record was blocked for a missing `safety_flagged` value, and such a record adds no colour. Both labels belong to the floor schematic in Claude for Manufacturing's `daily-production-report` skill.